Six minutes into recalculating nutrition labels for a recipe site, the agent's process exited. The logs show a brief API overload, a couple of repeated attempts, and then an exception, with the calculation unfinished.

The client was created with default settings, and the Anthropic Python SDK retries a request 2 times by default. That is too few for a loop that uses async tools on the Messages API, where a slow call is answered with `status: "running"` and its result is sent later: a short overload ends the loop while the call is still running. Anthropic's example loop raises the count:

```python
import anthropic

client = anthropic.Anthropic(max_retries=10)
```

Ten retries usually take under a minute, or longer if the API says how long to wait. The loop still ends if the last retry fails or the SDK doesn't retry the error.